A developer who hosts the agent behind an event-ticketing site is asked by her team lead what the outgoing requests reveal about the software and the company that sends them.

For self-hosted Claude Managed Agents, every model call and every request to list models has a `User-Agent` header that names the server software and its version. Where that header reaches Anthropic, such as on calls to the Claude API and to Microsoft Foundry, Anthropic can use it to count usage of self-hosted Managed Agents.

The header itself doesn't identify her deployment. That doesn't make calls to the Claude API anonymous, because on those calls the server's credential identifies her organization. Her answer for a Claude API deployment has two parts: `User-Agent` tells which software and version made the request, and the credential tells which organization it belongs to.